Priya runs a hosted analytics server that speaks the Model Context Protocol (MCP), and she keeps emailing new users a note that says which extra header their client has to attach to its requests. She wants the listing itself to carry that instruction.

The MCP Registry, which is currently in preview, supports this for remote servers, meaning servers reached at a public URL. A publisher describes each remote endpoint in the `remotes` property of `server.json`. Adding a `headers` property to that `remotes` entry instructs MCP clients to send specific HTTP headers:

```json
"remotes": [
  {
    "type": "streamable-http",
    "url": "https://analytics.example.com/mcp",
    "headers": [
      {
        "name": "X-API-Key",
        "description": "API key for authentication",
        "isRequired": true,
        "isSecret": true
      }
    ]
  }
]
```

Because the Registry is in preview, Priya should expect that breaking changes or data resets may occur before general availability.